**Two forms of the `events.stream` context manager**

`client.beta.sessions.events.stream(session_id=session.id)` in the Anthropic Python SDK (beta namespace) is a context manager that yields a Claude Managed Agents session's events, and it has two usage forms. In the stream-first form, the `with` block posts a `user.message` through `client.beta.sessions.events.send(...)` and then iterates. In the standalone form, the block sends no opening message and goes straight to iterating.

```python
# Stream-first
with client.beta.sessions.events.stream(session_id=session.id) as stream:
    client.beta.sessions.events.send(
        session_id=session.id,
        events=[{"type": "user.message", "content": [{"type": "text", "text": "Review the auth module"}]}],
    )
    for event in stream:
        ...

# Standalone
with client.beta.sessions.events.stream(session_id=session.id) as stream:
    for event in stream:
        ...
```